Before a release, the maintainer of a museum audio-guide script generator set aside two weeks to rewrite every prompt from scratch, because the backend was moving from Claude Fable 5 to Claude Fable 5.1. That rewrite is probably unnecessary. Prompts that work on Claude Fable 5 should perform well on Claude Fable 5.1 without changes.

The better plan is to switch models, keep the prompts as they are, and watch the output for a handful of behavioral differences. Anthropic's prompting guidance describes these differences for both Claude Fable 5.1 and Claude Mythos 5.1, and it is organized by symptom: prose that runs long and dense, agents that say little between tool calls, turns that stop early, and so on. If the generated tour scripts come out denser than visitors can follow, the maintainer adjusts for writing density and leaves the rest of the prompt set alone.